A litigation associate spends her days deep in one case and wonders whether a tool she installed acts only when she asks, or also keeps an eye on things while she is busy. The Legal Builder Hub plugin, in Anthropic's claude-for-legal GitHub repository, does both, and it keeps the two kinds of work separate.

Interactive commands run when she invokes them, and they are meant for when she is working a matter. To search the watched registries of community legal skills, for example, she types:

```
/legal-builder-hub:registry-browser [query]
```

Scheduled agents run on a schedule instead, in the README's words "for what moves while you're not looking." The plugin lists one such agent, registry-sync, which checks the watched registries for new and updated skills, weekly by default.